# Reference: Claude Code versions required for Code Mode

Code Mode is the experimental Claude Code feature in which Claude writes JavaScript that makes several tool calls in one step. Its minimum version depends on the setup.

| Setup | Minimum Claude Code version |
|---|---|
| Baseline, on either release channel | v2.1.323 |
| Agent teams on | v2.1.326 |
| A mod that hooks tool calls | v2.1.327 |
| Feature-flag fetching off | v2.1.329 |
| OpenTelemetry events and metrics on | v2.1.329 |
| A cloud provider | v2.1.331 |
| Tracing on | v2.1.333 |

**Below the baseline.** A version older than v2.1.323 starts without Code Mode. It sometimes gives the reason `it isn't open to your account yet` and sometimes doesn't.

**Accounts and providers.** A Claude subscription or a Console account works. Cloud providers such as Amazon Bedrock, Google Cloud's Agent Platform, and Microsoft Foundry work from v2.1.331. Code Mode can't be used through a gateway, with Claude for Government, or in an organization that uses the HIPAA configuration.

**Agent teams.** Meeting the version isn't the whole condition. Teammates run in Code Mode in the default in-process display mode, and they start without it in split panes.

**Mods.** When an update on the `stable` channel doesn't reach v2.1.327, switch to `latest`.

**Reading the table.** Find every row that applies and take the highest number. A developer on Amazon Bedrock with agent teams on needs v2.1.331, and turning tracing on raises that to v2.1.333.